How does an organization's HTTPS endpoint know that the conversation transcript it just received was sent by Anthropic? With Inference hooks for Claude Enterprise, where that endpoint is the AI security server that allows or denies governed prompts, the answer is a signature on the request. The signature is applied only after the organization has generated its signing secret, so verification depends on that step. The signing scheme is the one defined by the Standard Webhooks specification.